**I seem to remember the Zoom Windows Video SDK example sets heap memory mode for video, share and audio raw data when initializing. Do I have that right?**

You do. In the C++ quick start of the Zoom plugin's `video-sdk/windows` skill, in Anthropic's knowledge-work-plugins repository, all three raw data memory fields of `ZoomVideoSDKInitParams` get `ZoomVideoSDKRawDataMemoryModeHeap`. The example also sets the domain to `https://zoom.us`, turns logging on and supplies a log file prefix:

```cpp
ZoomVideoSDKInitParams init_params;
init_params.domain = L"https://zoom.us";
init_params.enableLog = true;
init_params.logFilePrefix = L"zoom_win_video";
init_params.videoRawDataMemoryMode = ZoomVideoSDKRawDataMemoryModeHeap;
init_params.shareRawDataMemoryMode = ZoomVideoSDKRawDataMemoryModeHeap;
init_params.audioRawDataMemoryMode = ZoomVideoSDKRawDataMemoryModeHeap;

ZoomVideoSDKErrors err = video_sdk_obj->initialize(init_params);
```

Calling `initialize` on the SDK object, `video_sdk_obj`, returns a `ZoomVideoSDKErrors` value.